`snapshot.transcriptEntries` gives the transcript entries of a streaming snapshot in Claude for Foundation Models, the beta Swift package for Apple's Foundation Models framework on the OS 27 betas. Walking those entries for each element of `streamResponse(to:)` lets an app render server-side searches inline while the answer is still streaming. The segments are inspected for text or tool activity the same way as those of `session.transcript`. Here `session` is a `LanguageModelSession` and `prompt` is the request.

```swift
for try await snapshot in session.streamResponse(to: prompt) {
  for case .response(let entry) in snapshot.transcriptEntries {
    for segment in entry.segments {
      if let activity = entry.claudeServerToolActivity(for: segment) {
        if case .webSearch(let search) = activity.content { print("Searched for \(search.query)") }
      } else if case .text(let text) = segment {
        print(text.content)
      }
    }
  }
}
```